The `xlsx` skill in the Excel demo of Anthropic's claude-agent-sdk-demos repository marks one instruction as critical: "Always use Excel formulas instead of calculating values in Python and hardcoding them." The stated reason is that the spreadsheet stays dynamic and updateable. The rule covers all calculations, including totals, percentages, ratios and differences. An average, for instance, is written with an Excel function:

```python
sheet['D20'] = '=AVERAGE(D2:D19)'
```